`tool_use_id` is the field of a `tool_result` block in the Messages API that links a result to the tool call it answers. A `tool_result` block carries one tool call's output back to Claude, and `tool_use_id` holds the `id` of the matching `tool_use` block. In Python, where `call` is one of the `tool_use` blocks from Claude's response:

```python
result = {"type": "tool_result", "tool_use_id": call.id}
```